**Which part of "Claude with Amazon Bedrock" should you study?**

The Claude Academy course "Claude with Amazon Bedrock" (academy.claude.com) is organized into modules, so a learner with a specific goal can tell where the relevant lessons are.

- If you need the basics of making requests, look at the module on working with the API.
- If you want to measure or improve prompts, the prompt evaluations and prompt engineering modules address those two jobs.
- If your project calls functions or searches documents, turn to the tool use module or the Retrieval Augmented Generation module.
- If you are curious about capabilities such as extended thinking or prompt caching, the features of Claude module is the place.
- If you plan to build with the Model Context Protocol (MCP), the MCP module fits. It introduces MCP and its clients, sets up a project, and covers defining tools, the server inspector, implementing a client, defining and accessing resources, defining prompts, and prompts in the client. A review and a quiz finish it.
- If your interest is agents, choose the Agents module. Its lessons are Claude Code in action, enhancements with MCP servers, parallelizing Claude Code, automated debugging, Computer Use, how Computer Use works, and qualities of agents.

MCP appears in two of these modules. The dedicated MCP module teaches the protocol through tools, resources, prompts and a client, while the Agents module has its own lesson called "Enhancements with MCP servers".